**Q: New admin here. Claude Enterprise lists Owner, Admin, User, Custom and so on. How do these fit together?**

They fall into three kinds of roles. Admin roles (Primary Owner, Owner and Admin) decide who can change settings in your Claude Enterprise organization, such as inviting members. The user role, called User, covers what members can do in Claude: their capabilities, which models they can access, and which tools Claude may use on their behalf. Custom roles are permission sets your organization defines when the built-in roles don't fit. A custom role isn't limited to ordinary members, since it can carry either admin permissions or user permissions.